# Roster delegation and workflow runs compared

Claude Managed Agents (beta) gives an agent two ways to spread work across other agents. Both are configured in the agent's top-level `multiagent` field.

With a **roster**, the coordinator sends well-scoped tasks to the agents it has been given, each working in its own session thread. A session holds 25 child threads at once, so a job with more pieces than that has to proceed in batches.

With **dynamic workflows**, the agent writes a *workflow*: a program that runs many agents in phases and merges their results. The server executes that program in the background, and the execution is called a *workflow run*. The agent does not have to wait for it. It can move on to other work or end its turn while the run continues. When the pieces outnumber what a roster can handle simultaneously, a run gets through them with no batching.

| | Roster | Workflow run |
|---|---|---|
| Declared in | `subagents.predefined_agents` | `workflows` |
| More pieces than 25 threads | Batches | No batches |
| On the older `coordinator` type | Listed agents only | Cannot be started |

The last row is a firm limit. A `{"type": "coordinator", "agents": [...]}` block delegates solely to its listed agents, so workflow runs require `multiagent_20261001`. Amazon Bedrock takes only the `coordinator` type.

Workflows fit any agent that uses other agents and any job made of many pieces: reviewing hundreds of documents, cross-checking many sources, or applying one step to a long list of items. The cost grows with the number of agents, because each one in a run uses tokens. A session with workflows on therefore needs a budget, and a team asked to keep costs down leaves workflows disabled.